Turning traces off doesn't stop a collector named in an administrator-managed settings document, such as the one the Enterprise Admin Console delivers, from receiving fixed-value details of Claude's scripts and failed tool calls: Claude for M365 also puts them on the log records sent to that collector. On traces, the same details follow the destination of the add-in's other traces. Administrators can find the fields listed in the `agent.tool_execution` table of the guide to configuring a custom OpenTelemetry collector.